# Design note: one download helper for several Claude platforms

Our helper retrieves file content from the Download File endpoint, whose path ends in `/v1/files/{file_id}/content`. Example requests exist for the Claude API at `api.anthropic.com`, Claude Platform on AWS, Google Cloud (Anthropic managed) and Microsoft Foundry. They share the header `anthropic-version: 2026-10-21` and differ in base URL and authentication, so the helper keeps those two items as per-platform settings.

## Where the workspace goes

The AWS and Google Cloud requests both name a workspace, in different places. Claude Platform on AWS carries it in the `anthropic-workspace-id` header of a request signed with AWS SigV4:

```bash
curl https://aws-external-anthropic.$AWS_REGION.api.aws/v1/files/$FILE_ID/content \
    -H 'anthropic-version: 2026-10-21' \
    --aws-sigv4 "aws:amz:$AWS_REGION:aws-external-anthropic" \
    --user "$AWS_ACCESS_KEY_ID:$AWS_SECRET_ACCESS_KEY" \
    -H "x-amz-security-token: $AWS_SESSION_TOKEN" \
    -H "anthropic-workspace-id: $ANTHROPIC_AWS_WORKSPACE_ID"
```

Google Cloud (Anthropic managed) places both the project and the workspace in the URL. Its bearer token is a gcloud access token:

```bash
curl https://claude.googleapis.com/v1/projects/$ANTHROPIC_GOOGLE_CLOUD_PROJECT/locations/global/workspaces/$ANTHROPIC_GOOGLE_CLOUD_WORKSPACE_ID/invoke/v1/files/$FILE_ID/content \
    -H 'anthropic-version: 2026-10-21' \
    -H "Authorization: Bearer $(gcloud auth application-default print-access-token)"
```

The helper therefore accepts a workspace ID as input and lets each platform's settings decide whether it becomes a header or a path segment.

## Reporting HTTP 400 failures

A 400 status from Download File has several possible codes. Apart from `file_not_downloadable`, the endpoint can return `organization_on_hold`, `cmek_key_network_blocked`, `cmek_key_disabled` or `claude_code_key_creator_not_member`, all with status 400. The helper passes the exact code on to its caller.